Editors at a history magazine draft articles with Claude on their own computers. A developer is asked to generate footnotes from those sessions and to print, at the top, the instructions that Claude was running under. The parser finds neither.

Local session transcripts, which the Claude Compliance API returns for sessions on users' machines, leave out both items. The session's system prompt is not included, and a marker message stands in for it. Citation metadata on `text` blocks is not included either, so a response's wording arrives without structured citation data.

The developer should not print the marker message as though it were the instructions. The transcript still supplies user prompts, assistant responses and tool activity, which is enough for a record of the drafting. Footnote data and the system prompt text need another origin.